*From a developer debugging an early exit:* My Go client for Claude Managed Agents quits the moment the agent needs something from me. I break on every idle status, since idle means done. Right?

*Reply:* Not always, and that assumption is the bug. An idle event carries a stop reason, and `"requires_action"` tells you that the session has stopped to wait on your client, for example on a tool call paused for a decision. The turn is still unfinished, so stay on the stream. Test the reason before leaving, inside the `AsAny()` type switch of a `stream.Next()` loop labeled `events:`:

```go
case anthropic.BetaManagedAgentsSessionStatusIdleEvent:
    if event.StopReason.Type != "requires_action" {
        break events
    }
    // requires_action: waiting on you, keep streaming
```

Any other stop reason on `BetaManagedAgentsSessionStatusIdleEvent` is your cue to exit the loop.